**Decision guide: spreading Claude Code work across agents, sessions, and machines**

The Claude Code releases of August 7 and 8, 2026 changed several ways of distributing work. Choose by what you need.

**You want web, mobile, or desktop sessions to run on your own machines or containers.** Use a self-hosted environment. Version 2.1.224 (August 7, 2026) added `claude self-hosted-runner` for this purpose, on Team and Enterprise plans.

**You want a single session to delegate many tasks over a long period.** Use subagents within that session. Version 2.1.224 dropped the limit of 200 subagent spawns per session, which had caused long-running sessions to refuse new agents. Limits on concurrency and depth remained in force, so plan around those.

**You want separate sessions to coordinate.** Use cross-session `SendMessage`, also added in 2.1.224 and released for macOS and Linux. Sessions on any of your machines could message one another, and `ListAgents` was the way to discover them.

**You want to contact a Remote Control session on another machine before it contacts you.** This took version 2.1.225 (August 8, 2026). Earlier, `SendMessage` could only answer such a session after receiving a message from it. The newer version could start the exchange by name, with `ListAgents` listing those sessions as `name [ref]`.

**You have a local session and a remote session with the same name.** From 2.1.225, a Remote Control recipient that you had already confirmed kept its place: Claude Code did not swap it for the same-named session on this machine when its own list couldn't be checked.